A field that an eval runner leaves empty or zero on one case will be empty or zero on all N cases, and it usually cannot be reconstructed once the full run of a Claude app has finished. The claude-api skill guards against this with an early check of a written row for `usage`, `model`, the trace file and the chosen guardrail fields, repairing the runner until a row lacks nothing. That row comes from running a few inputs, or the whole set when it is cheap: the pilot.